In Step 4b of the portfolio-rebalance-review skill (Claude for Financial Advisors), Claude saves the proposed book as its own household, because the platform's performance comparison reads saved portfolios. The name follows this pattern:

```
{Household Name} — Rebalance Review {YYYY-MM-DD} (Proposed)
```

It is built from Step 4's post-trade weights and carries forward the proxy and exclusion decisions the advisor already made. Accepting the comparison counts as the advisor's agreement to this save, since the offer in Step 6 says that it saves one, so Claude doesn't ask again.